Claude voice mode was the starting point for a prototype made over one weekend at Mid-Ohio Food Collective. Mark Mollenkopf, the food bank's Director of Software Engineering, described it in Anthropic's case study: "Our business analyst spent several hours at a food bank in northeast Ohio, and on his two-and-a-half-hour drive home, he had a Claude conversation. By Monday morning, he had a working prototype to send to me."